Running `/login` is the fallback, not always the first step, when Claude Code's agent view reports that a login is needed. First check whether a recognized error message appears after that report, because the fix for the recognized message takes priority. Use `/login` only when there is no such message. The agent view text in question is `login required — run /login`.